**I keep a config file of model limits that I copy in by hand. Can my code look up what Claude Opus 5 supports instead?**

Yes, the Models API exists for that job. It lets you query the limits and capabilities of Claude Opus 5 programmatically, so your application can ask for them instead of depending on numbers someone typed into a file. The model's ID on the Claude API is `claude-opus-5`. As a reference for checking your current config, Claude Opus 5 has a 1M-token context window, a 128K-token maximum output on the synchronous Messages API, and adaptive thinking with a default effort of `high`.